# Review comments on a pasted batch of IP allowlist entries

A developer proposed this input for an organization's IP allowlist, the beta setting that denies covered requests from addresses outside a listed set of ranges:

```
10.0.0.0/8, 203.0.113.5, 203.0.113.0/24, 2001:db8::/16
```

**On the overall shape: approved.** A comma-separated line followed by Enter adds several values at once. The button to click first is **Add entry** in the Claude Console (Claude Platform) and **Add IP range** in claude.ai (Claude Enterprise). Both products finish with **Save** and a confirmation. The list has room for 1,000 entries in total, and this batch is far below that.

**On `10.0.0.0/8`: remove.** Its prefix length is within the IPv4 limit of `/8`, but it's a private range. Anthropic compares the public address of each request with the list, so replace this value with the addresses that your traffic uses when it leaves the network.

**On `203.0.113.0/24`: approved.** This is CIDR notation, an address followed by a prefix length, and it is narrower than `/8`.

**On `2001:db8::/16`: too broad.** IPv6 ranges can be no broader than `/32`. A value such as `2001:db8::/32` fits the limit.

**On `203.0.113.5`: valid, with a warning.** Single addresses are accepted. The author says that this one belongs to a shared proxy. An attacker who holds a leaked key or a stolen sign-in could potentially use it by going through that proxy, so the team should weigh that before listing it.

Revised input, pending the real public addresses and the proxy decision:

```
203.0.113.0/24, 2001:db8::/32
```